**Copy or no copy when a personal Claude account closes**

Once a Team or Enterprise member has chosen "Start fresh" for their personal Claude account, the remaining question is whether they leave with a copy. The outcome for the account is the same in both cases: it closes, and Anthropic deletes its data according to its data retention practices. Someone who wants their chats, projects, and memory (uploaded originals excluded) picks "Download your data," where it's offered. Someone with no use for a copy picks "Delete your data." Taking the download doesn't keep the account or its contents alive.